**Q: A friend on a Pro plan says her Claude in Chrome side panel runs as a Cowork session. Mine at work, on Enterprise, is the classic one. Is my install broken?**

Probably not; the difference depends on the plan. On Pro, Max, Ultra and Team plans, the side panel of the Claude in Chrome browser extension runs as a Claude Cowork session. On Enterprise plans, it runs as a Cowork session only after an owner has enabled that for the organization. Wherever the Cowork side panel isn't enabled, users have the classic side panel, and the organization's existing settings apply to it unchanged. You would see the Cowork version once your organization's owner turns it on.